**Interrupt first or archive first?**

*Claude Managed Agents, self-hosted. Flagged agent is fixed. Three of its sessions are still running, and the rest are idle.*

Interrupt first. After a risk detection fix, stop the three running sessions before you touch anything else. Only then go through all of the agent's sessions, the idle ones included, and either update each session's tools or archive it. This pass is needed because existing sessions keep the tools they started with.

Think before you pick the archive route for any of them. An archive cannot be reversed, and a session's files can be lost once it is archived. Updating the session's tools is the other option available to you.